**Total beginner: my Python `sessions.create` call has the agent and the environment. What else goes in so the agent's login-protected MCP tools work?**

Add one more keyword argument, `vault_ids`, holding a list with the ID of your vault. A vault is where Claude Managed Agents (beta) keeps stored OAuth credentials for MCP tools that require authentication.

```python
vault_session = client.beta.sessions.create(
    agent=agent.id,
    environment_id=environment.id,
    vault_ids=[vault.id],
)
```

Here `agent`, `environment` and `vault` are resources that already exist, and the vault should have its credentials registered. Keep the square brackets, because the value is a list even with a single vault. Anthropic refreshes the tokens for you. On Amazon Bedrock, most session samples need changes, so check the Bedrock-specific guidance first.